**`Federation.Rules.Get` and `Federation.Rules.Update` (Anthropic Go SDK)**

`client.Organization.Federation.Rules.Get` in the Anthropic Go SDK takes a federation rule ID and calls GET /v1/organizations/federation_rules/{federation_rule_id}. `client.Organization.Federation.Rules.Update` takes the same ID plus an `anthropic.OrganizationFederationRuleUpdateParams` body and calls POST on the identical path. Each method returns a `*anthropic.FederationRule` and an error.

```go
client.Organization.Federation.Rules.Get(ctx context.Context, federationRuleID string) (*anthropic.FederationRule, error)
client.Organization.Federation.Rules.Update(ctx context.Context, federationRuleID string, body anthropic.OrganizationFederationRuleUpdateParams) (*anthropic.FederationRule, error)
```